A product owner at a ticketing startup keeps a list of customer requests that engineering has marked as too costly, next to a cleanup backlog nobody has time for. Each planning meeting turns into an argument over how much the team can build.

Anthropic's article on the key benefits of agentic coding argues that faster development changes this arithmetic, which it calls project economics. Agentic coding means AI agents such as Claude Code carrying out whole tasks autonomously. With that speed, the article says, tasks that seemed too expensive become feasible, and technical debt that would take months to address gets resolved incrementally. It adds that teams can iterate faster, experiment more, and respond to user feedback immediately rather than planning sprints around implementation capacity.